Missing debug lines in a custom logger have two possible causes with the Anthropic TypeScript SDK, and both are worth checking. One is on the SDK side: it passes along only the messages that its configured level allows, and the default is `'warn'`. The other is on the logger side, where a separate level can hide messages that did arrive. Pino, for instance, starts at `"info"`, which leaves debug messages out. The fixes are `logLevel: "debug"` on the client and this logger:

```typescript
const logger = pino({ level: "debug" });
```